Thinking draws on the same allowance as visible text under the Claude API's `max_tokens` parameter, which caps a single response. Because many Claude models think by default, a tight cap can end a response before any text is produced, and even a one-word answer needs room left for thinking. A roomier cap is not billed in itself: charges cover the tokens actually generated. Lowering effort usually reduces how many tokens that is.